At a ski resort, the maintenance supervisor opens the approval screen for the lift-inspection agent and cannot tell whether a waiting step is a routine sign-off or something unusual. The agent runs on Claude Managed Agents (beta), where the tool-use event already holds the answer. Every paused call has `evaluated_permission` set to `"ask"`, and the `evaluation` object beside it separates the two possible causes:

```json
{"type": "always_ask"}
```

```json
{"type": "auto", "evaluated_permission": {"type": "ask", "reason_code": "indeterminate"}}
```

The first form means the tool's resolved permission policy is `always_ask`, under which each call waits for approval. The second means the tool is under `auto`, the policy where the server judges each call, and the server reached no determination this time. The developer can sort the queue on `evaluation.type` and write her own label for each group, since `reason_code` is not text for end users.